During an on-call shift, Rafael wants a quick terminal check of the token issuers configured in his Anthropic organization, without writing a program.

One curl command to List Federation Issuers, a beta organization endpoint of the Claude API, does it:

```bash
curl https://api.anthropic.com/v1/organizations/federation_issuers \
    -H 'anthropic-version: 2026-10-21' \
    -H "Authorization: Bearer $ANTHROPIC_API_KEY"
```

The variable name can mislead. Although it reads `ANTHROPIC_API_KEY`, the bearer credential must be an OAuth access token with the `org:admin` scope, because Admin API keys are not accepted on this endpoint. Rafael can obtain that token from `ant auth login --scope org:admin` or from a workload identity federation rule. With no query parameters, the command returns up to 20 federation issuers and excludes archived ones.